The `httpx2.alias_httpx()` call, which makes `httpx` resolve to the fork `httpx2` across a process, is the better choice than import edits in two cases on `anthropic` Python SDK 1.x. One is an application that shares clients, transports or exception types between the SDK and its other `httpx` code. The other is an application relying on tracing, APM or HTTP-mocking tools that patch `httpx`. Neither case extends to a library, which never adds the call to its import path on behalf of its users and edits its imports instead.